A project manager building a timeline for a new study has an AI-generated draft plan and needs to know which gates stand between that draft and the start of the study. The README of the Clinical Trial Protocol skill, part of the Claude for Healthcare plugin in anthropics/healthcare, lists five items as required before proceeding with a clinical study:

- Biostatistician review and sample size validation
- An FDA Pre-Submission meeting
- IRB (institutional review board) review and approval
- Engagement of a clinical expert and regulatory consultant
- Legal review of the protocol and informed consent

These steps are needed because the skill's protocols are preliminary and do not constitute official FDA or IRB determination or approval. He enters each of the five as a milestone that must close before the study proceeds.